# Role permissions in the Claude API's compliance endpoints

The Claude API's List Compliance Role Permissions endpoint answers one question: what does a given role in a given organization permit? It is a read operation, called as:

```
GET /v1/compliance/organizations/{org_uuid}/roles/{role_id}/permissions
```

The path narrows from organization to role to permissions, and two string path parameters fill it in. `org_uuid` is the organization's UUID. `role_id` identifies the role and is a tagged ID, an identifier that looks like `rbac_role_abc123`. Each call therefore concerns exactly one role.

The response is an object with three fields. `data` is an array of permission objects. `has_more` is a boolean, and `next_page` is either a string or null; these two support pagination, the retrieval of a long list across several requests.

A permission object pairs an action with the resource that it applies to, using three strings:

- `action` is the action permitted on the resource.
- `resource_id` is the identifier of the resource that the permission applies to.
- `resource_type` is the type of that resource.

An example `200` response contains this permission in `data`:

```json
{
  "action": "claude_code",
  "resource_id": "a1b2c3d4-e5f6-4789-a012-3456789abcde",
  "resource_type": "organization"
}
```

Read together, the three fields say that the role permits the action `claude_code` on a resource of type `organization`, and that the resource in question is the one identified by the UUID in `resource_id`.